Suppose an app stores Sign in with Claude (beta) tokens separately on a user's phone and laptop. Signing in again on the phone with offline access, the approval that lets the app retain access, ends the tokens on the laptop. Because of that side effect, an app with per-device token storage should leave it to the user to begin the new sign-in instead of launching it automatically. This applies when a token refresh comes back with `invalid_grant`.